**Reviewing code at the volume agents produce it**

How can code be reviewed at the volume that AI agents generate? The team behind Claude Code answers with a process that spans from self-checking, in which Claude verifies the work it has done, to approval by humans that is tiered according to risk. Readers who want to take up the same approach get an adoption checklist along with the description. Both appear in the article "How the Claude Code team does code review".